`agent-memory-2026-07-22` belongs to one feature of Claude Managed Agents (beta), namely Memory Stores. The Anthropic SDK sends it on every `client.beta.memory_stores.*` call, so the developer has nothing to configure. There is one thing to avoid: adding the general header `managed-agents-2026-04-01` to such a call. The request would then hold both headers, and a memory store request with both returns a 400.